**Both a Foundry API key and an Entra identity are available to our self-hosted Claude Managed Agents server. Which will it pick?**

One environment variable decides. If `ANTHROPIC_FOUNDRY_API_KEY` is set, a server with `inference.provider: foundry` authenticates to Microsoft Foundry with that API key. If the variable is unset, the server gets a Microsoft Entra ID token instead. To use Entra ID, make sure the variable isn't set.

Should you prefer the key, where it goes depends on the install. In the Compose stack, pass the variable to the server. On Kubernetes, put it in the `cma-server-upstream` Secret. That Secret has another name when your server values file contains `earlierNames: true`, so look up its earlier name in that case.